**Q: I'm a solo practitioner with nobody above me. How does the corporate-legal plugin's setup handle escalation for someone like me?**

For a solo or small firm without a hierarchy, the cold-start interview skill in Anthropic's corporate-legal plugin (anthropics/claude-for-legal) tells Claude to skip or reframe internal escalation-chain questions. In place of "who approves above your authority," Claude is to ask "when do you bring in outside counsel for a second opinion." The `**Escalation:**` line in the `## Company profile` section of the config is then written around consultation triggers, such as an outside counsel firm or a named senior colleague, and not around internal approval levels. One question stays put: if you use the M&A module, its "deal lead" question still applies to you.